**Why `aws` or a signed commit can fail in an unattended script**

An `aws` call or an SSH-signed `git commit` can fail inside a scripted Claude Code run because it cannot find its credentials. An unattended `claude -p` run has no one to answer an approval request, so if rerunning the command outside the sandbox requires approval, the rerun is refused. Credential access has to be arranged on whichever machine executes the script. The cause is the Bash sandbox: when it is turned on, Claude Code v2.1.341 and later versions keep common credential locations hidden by default.